**Choosing a workspace when one federation rule covers several**

*Our Workload Identity Federation rule on the Claude API spans a few workspaces. How does the Anthropic Terraform provider know which of them my pipeline means?*

The federation profile file tells it. That profile is the JSON file, saved as `configs/<name>.json` in the configuration directory, that names your rule, service account, organization and identity token file. When the rule covers all workspaces or more than one, the `workspace_id` setting in this file names the workspace to use. Put the workspace you want in that setting, then set `ANTHROPIC_PROFILE` to `<name>` in the job so that the provider picks up the profile.